**Why Claude Tag keeps access after a channel's bundle is detached**

An admin who detaches an access bundle from one Slack channel may find that Claude Tag can still use tools there. Only what that channel added has gone away; anything granted through bundles on the workspace or on the organization-wide Slack page remains in force. A channel can extend what it inherits but cannot subtract from it, because its access is everything from the higher levels combined with its own. This follows from the way Claude Tag scopes inherit downward.